A game studio connects Claude Enterprise to its internal build status server. The developer who ran the installation has two chores on her list: repeat the provisioning step, and retire a certificate authority (CA) that nothing uses any more.

For MCP tunnels in Claude Enterprise, both chores count as setup repairs, which include running setup again and revoking an unused CA. The procedures are in the Setup repairs guide at https://platform.claude.com/docs/en/agents-and-tools/mcp-tunnels/claude-enterprise/repairs.

She should check the network path before a second run. The `setup` component connects to `api.anthropic.com` on TCP 443 on each run with a setup token, including a later CA replacement. If the studio has a Claude IP allowlist, Anthropic checks the egress address when setup runs, and a missing address makes setup fail with 403.